**Say my org UUID is `25f6429a-3293-49bf-afed-cb312911554b`. What origin should my Access Transparency checkpoints carry?**

For that illustrative UUID, the origin of the transparency log (beta) is:

```text
axt.anthropic.com/25f6429a-3293-49bf-afed-cb312911554b
```

The origin is the fixed string naming your organization's log, and the rule is `axt.anthropic.com/` followed by the organization UUID. Build it in your own code. Get the real UUID from `platform.claude.com/settings/organization` in the Claude Console.

The Compliance API's Activity Feed serves the identical value as `organization_uuid`, yet neither the UUID nor the origin should be read from an API response. That value is what ties a signed checkpoint to your organization, so it has to come from somewhere other than the API under verification.